A stale watch list looks current while being wrong, which makes it worse than having no list at all. That reasoning sits behind a 90-day rule in Anthropic's claude-for-legal product-legal plugin. Once the last-verified date is over 90 days old, every entry needs verification before use, and Claude is to state when the list was last verified and that it is serving only as a checklist of areas to search rather than a record of current status. Skills check that date before anything else when they read the plugin's currency watch file, `references/currency-watch.md`.